"Can it already see everything on my laptop?" asks a history teacher who has just set up Claude on her desktop. Her drive holds lesson plans alongside years of family photos, and she wants help only with the lesson plans.

Claude Cowork sees no files until the user explicitly connects a folder. Granting folder access is an optional part of first-time setup, so she can leave it undone at the start. The first time she asks Claude Cowork to work with files, she will be prompted to connect a folder, and she can choose the one that holds her lessons. The choice is not final: she can connect more folders later, for example when she begins preparing another course.